`memory/context/company.md` is the file where the memory-management skill of Anthropic's productivity plugin (anthropics/knowledge-work-plugins) stores full company context. The skill's sample version has tables for tools and systems, teams, and processes. CLAUDE.md, the short working-memory file that Claude checks first, does not repeat this material and holds a quick reference only.